`stream()` and `finalMessage()` are the two Anthropic TypeScript SDK methods that a manual streaming agentic loop combines with a tool-use loop. An agentic loop is one in which Claude's tool calls are handled over repeated turns. `client.messages.stream()` delivers a turn's events as they are generated, and `finalMessage()` returns that turn as a complete `Anthropic.Message`. The streaming part of one turn, with tool definitions and tool handling omitted, is:

```typescript
const stream = client.messages.stream({
  model: "claude-opus-5-6",
  max_tokens: 64000,
  messages,
});
const message = await stream.finalMessage();
```